**Building a cancel button for a workflow run**

A cancel button in an app on Claude Managed Agents (beta) has no event to send that directly terminates a workflow run. Working thread by thread fails as well: stopping a run's thread by ID isn't supported, and archiving one is refused until the run has closed. The button can ask the agent to stop its runs. The client action able to end a run itself is archiving the session, though that request might return 400 while a run is open.